**I'm switching a script from cURL to the `ant` CLI. Will the structured JSON from Claude land somewhere different, and is it always valid against my schema?**

The location stays the same. With JSON outputs (`output_config.format`) on the Claude API, the schema-following JSON comes back in the response's text content block for both cURL and `ant` requests. For a four-field contact schema, `claude-opus-5-6` returns text like this:

```json
{
  "name": "John Smith",
  "email": "john@example.com",
  "plan_interest": "Enterprise",
  "demo_requested": true
}
```

"Always" goes too far, though. In rare cases a response might not match your schema. On models later than Claude 5.5, a stop reason can tell you when that has happened, so have the script look at it before using the JSON.